**`created_by` on a Managed Agents agent (Amazon Bedrock)**

`created_by` identifies the caller that created an agent in the Claude Managed Agents beta on Amazon Bedrock. It is the same on every version of the agent and is null when no creator was recorded. Its `type` takes one of four values:

- `person_actor`, a person who signed in through an identity provider, has `issuer` and `subject`.
- `role_actor`, an IAM role, has `arn` and `role_id`.
- `iam_user_actor`, an IAM user, has `arn` and `iam_user_id`.
- `root_user_actor`, the root user of an AWS account, has `arn`.